**Update Bundle Plugins (Claude Tag, Claude API beta)**

Update Bundle Plugins is a method among the Claude API's beta organization endpoints for Claude Tag. It replaces the Plugins that a Bundle holds, which are the Plugins that load in sessions able to use that Bundle. The method is called with a POST request:

```
POST /v1/organizations/claude_tag/bundles/{bundle_id}/plugins
```

The new list goes in the `plugin_ids` body parameter. Bundles that are managed in claude.ai cannot be updated with this method, and such a request returns HTTP 400.